**Q: So when Yoodli moved its live roleplays from Claude Sonnet to Claude Haiku 4.5, the main gain was speed and feel rather than better conversations, right?**

Right. Anthropic's case study on Yoodli, the AI sales roleplay platform, says the shift to Claude Haiku 4.5 didn't change the quality of conversations, because Claude Sonnet had already set that bar. What changed was the feel of the interaction. With faster responses, learners stay in the flow of the conversation instead of waiting on the system, and practice sessions feel more like real calls as a result. Claude Sonnet still has a role at Yoodli: together with Claude Opus, it handles feedback, analysis and scoring.